Memory stores in Claude Managed Agents are not eligible for zero data retention, abbreviated ZDR. A memory store is a beta feature that keeps an agent's information available across sessions. One exception to the ineligibility exists: self-hosted Managed Agents under Legacy ZDR. Both parts of that condition matter, since it names self-hosted Managed Agents and it names Legacy ZDR specifically. Outside that case, the ZDR status of memory stores is "Not eligible."